To count as an Agent Skill, a folder needs just one particular file. That file identifies the skill in YAML frontmatter, where both a `name` and a `description` must be present, and below the frontmatter it gives the agent Markdown instructions to follow. Anthropic's January 22, 2026 article on Agent Skills names this required file SKILL.md, shown here in an example skill folder:

```
brand-style-guidelines/
├── SKILL.md
├── docs.md
├── slide-decks.md
└── apply_template.py
```